# Decision guide: choosing query parameters for List Federation Rules

The Claude API's List Federation Rules endpoint, `GET /v1/organizations/federation_rules`, is a beta organization endpoint that returns your organization's workload identity federation rules. It has four query parameters, all optional. These questions tell you which to send.

**Do you care about only one federation issuer?** Send `issuer_id` with that issuer's ID as a string. The results then contain only rules that reference that issuer. Leave it out when you want rules regardless of issuer.

**Do you need archived rules?** Send `include_archived=true`. Without it, the default of false applies and archived rules are excluded. A view of current rules can skip the parameter, while a full historical list needs it.

**How many rules should each response hold?** The `limit` parameter controls page size. Omit it and you get the default of 20 per page. Any value from 1 through 100 is allowed. A larger value means fewer requests for a long list, but 100 is the ceiling.

**Is this a follow-up request?** Only then send `page`, set to the `next_page` cursor from the previous response.

A request for one issuer's rules, archived ones included, at the largest page size looks like this:

```bash
curl "https://api.anthropic.com/v1/organizations/federation_rules?issuer_id=$ISSUER_ID&include_archived=true&limit=100" \
    -H 'anthropic-version: 2026-10-21' \
    -H "Authorization: Bearer $ANTHROPIC_API_KEY"
```

Here `$ISSUER_ID` holds the issuer's ID, and `$ANTHROPIC_API_KEY` must hold an OAuth access token with the `org:admin` scope, not an Admin API key.